High contrast makes typography interesting, according to an example prompt Anthropic wrote for Claude. It suggests pairing display with monospace or serif with geometric sans, or using a variable font across weights. It asks for one distinctive font, used decisively and loaded from Google Fonts. On weight and size it wants extremes:

```
Use extremes: 100/200 weight vs 800/900, not 400 vs 600. Size jumps of 3x+, not 1.5x.
```

These rules belong to `<use_interesting_fonts>`, shown in the November 12, 2025 article "Improving frontend design through Skills".